A donor thank-you letter service has drafted a message asking all of its nonprofits to reconnect, because the back end moved to a different service account. Most of those nonprofits don't need the message.

The service uses Linked billing (beta, Claude API), so each nonprofit pays through its own Claude organization. The app's operator service account bills in one of two ways: with its own credential, naming the customer's user profile, or through the customer's own OAuth access token. After the operator is changed, only customers whose tokens the back end uses must link again. Those billed solely as the operator service account need nothing more.

Before contacting anyone, the developer confirms two things: the back end authenticates as the new operator service account, and that account is a member of the app's default workspace, where requests with customer tokens run.